**Q: We're a small crew and track our hours by job. How does payroll get split across those jobs?**

For a business that tracks labor to jobs, the payroll-prep skill in Anthropic's small-business plugin tells Claude to allocate wages expense using the job hours already captured on the timesheets. The cost applied to those hours depends on whether you have supplied a burden rate, the loading added on top of raw wages.

- If you have given a burden rate, Claude allocates at fully burdened cost.
- If you have not, Claude allocates raw wages and labels the allocation as raw wages.

The label tells anyone reading the job figures that no loading is included in them.